**Passing cells cluster up and to the right**

Commit to a minimum eval score ahead of time, then picture which pairings of Claude model and effort setting pass it. With more capable tiers placed higher and greater effort placed further right, the passing pairings gather in the upper right, because quality rises weakly in both directions. The least expensive passing option lies close to that cluster's lower-left edge, so that edge is the place to look. This layout of tier rows and effort columns is the model × effort grid used by the staircase walk.